`provider.log`, the file written by `TF_LOG_PROVIDER=DEBUG terraform apply 2> provider.log`, isn't ready to share the moment it's produced. The Anthropic Terraform provider redacts its own credentials and schema-sensitive fields in the API requests and responses it logs, but that redaction doesn't cover everything. A secret can remain in a field the schema doesn't mark as sensitive, or inside an error message. Check the file first.